**Q: Any numbers on Anthropic's sales agent?**

Carl Johnson, a sales development leader at Anthropic, reported several on September 30, 2026 for the company's buying agent, a Claude-powered chat agent built on Claude Managed Agents (beta). At that time the agent held thousands of conversations a day, around the clock. Johnson also compared the customers it escalated to the sales team with leads from the old Contact Sales form. The escalated customers turned into sales opportunities more than twice as often, and they closed about five days faster. He described them as arriving educated and more ready to make purchase decisions.